A developer-tools maintainer has packaged a server and two skills for people who write software with Claude Code. She also has a few commands and an agent, and she asks whether these can travel in the same package. In Claude Code they can. A plugin is Anthropic's package format for extending Claude, and a plugin bundle combines MCP servers and skills. Anthropic's announcement of September 25, 2026 adds that, in Claude Code, plugins can also include four more kinds of component: LSPs, commands, hooks, and agents. That wider list is stated for Claude Code specifically. To get the bundle into the Claude directory, she hosts it on GitHub and submits the repo through the directory submission portal, which is open to developers on paid Claude plans.